**What to install before running managed-agent sessions on Daytona**

Version 2.0 is the minimum for the `ant` CLI, and Python must be 3.11 or newer. Alongside those, have `jq` installed and a Daytona API key available. For authentication, a single `ant auth login` is enough, and an `ANTHROPIC_API_KEY` exported in the shell works as the alternative. Together these make up the requirements of the webhook-started Daytona sandbox demo in the anthropics/claude-quickstarts repository.